**How do I tell which value failed validation?**

I sent several filters in one Claude Compliance API request and got a 400 mentioning `activity_types[].0`. What does the `.0` mean?

**Answer:** Read the message from the left. When a query parameter's value fails validation, the Compliance API returns `invalid_request_error` with a message that opens with the parameter name, adds the element's position if the parameter is an array, and ends with the constraint that failed.

```text
activity_types[].0: Input is not one of the permitted values.
created_at.gte: Input should be a valid datetime or date, invalid character in year
```

In the first example, the element at position 0 of `activity_types[]` isn't a supported activity type. In the second, the `created_at.gte` value couldn't be parsed as a date or timestamp. Correct the named parameter and resend.